**Decision guide: how to test an Agent Skill at each stage**

An Agent Skill is a package of instructions for Claude, centered on a `SKILL.md` file. Developing one works best with two roles: Claude A, the instance that helps write and refine the instructions, and Claude B, a fresh instance that has the Skill loaded and puts it to work. Claude suits both roles because Claude models can write effective agent instructions and can identify the information an agent needs. What you do with Claude B depends on the stage.

**The Skill is newly drafted.** Run Claude B on related use cases. Watch whether it locates the right information, applies rules correctly and completes the task. Report any miss to Claude A in concrete terms, such as a forgotten date filter for Q4, and ask whether a section on date filtering patterns would help.

**The Skill already exists and needs improving.** Use actual tasks from real workflows, not test scenarios. Note struggles, successes and unexpected choices. Give Claude A those observations together with the current `SKILL.md`, apply its refinements, retest on similar requests, and repeat as new scenarios come up.

**Only you have used the Skill.** Share it with teammates and observe them. Ask three questions: Does the Skill activate when expected? Are the instructions clear? What is missing? Their feedback covers gaps left by your own usage patterns.

Across these stages the division of labor stays the same. Claude A identifies agent needs, you bring domain expertise, and Claude B's real usage reveals gaps, so changes follow observed behavior and not assumptions.